A geometry teacher once handed out a question where two answers were both defensible, and the class argued for ten minutes. Before using a check from Claude for Teachers, he wants to know what guards against that. In Anthropic's `k12-check-for-understanding` skill, the guard is Step 6 (Verify).

Claude is instructed to read `references/verification.md` in full and read both files back from `$OUTPUT_DIR`, or the deck and the guide when the check was made as slides. It then runs two gates on every item. The first asks whether more than one choice can be defended. The second asks whether each distractor, meaning each wrong choice, is one a real student's reasoning reaches. Claude fixes what the gates find and rewrites the files. The skill states that delivering a check that hasn't been through both gates "is a critical failure."